**Briefing: Anthropic's Life sciences AI adoption index**

*What it is.* The Life sciences AI adoption index is a page on claude.com through which Anthropic offers two resources to life sciences organizations. One is the AI Adoption Assessment, a questionnaire. The other is a downloadable step-by-step guide to building, piloting and scaling AI in regulated science.

*The assessment.* An organization answers nine questions on areas that include executive commitment, data infrastructure and regulatory readiness. The result is an AI adoption score that shows where the organization lines up. The score determines the insights and next steps that the organization receives, and these are specific to its stage. Anthropic names three stages: building the foundation, running early pilots, and being ready to scale.

*The guide.* The download is titled The Enterprise AI Transformation Guide for Life Sciences. Anthropic describes it as a step-by-step playbook on AI governance, pilot selection and scaling in regulated science. It carries results from FutureHouse, Garvan Institute, Bluenote and Biomni.

*How the guide is arranged.* There are four parts, in this order:

1. "Lay the foundation"
2. "Launch a pilot"
3. "Scale impact"
4. "Real results"

The first three parts give guidance for successive phases of adoption, and the fourth reports customer outcomes.